**Deleting a wrapper whose only job was adding one setting**

In a gardening-advice app, someone once wrote a small function that intercepts every outgoing Claude request, merges in a low-level network setting and forwards the call unchanged. It does nothing else, yet each new teammate has to read it.

The Anthropic TypeScript SDK has an option for exactly this case. `fetchOptions` takes `RequestInit` options, the settings for a `fetch` call, and applies them while the existing `fetch` function stays in place. The wrapper can go, and its setting moves into the constructor:

```typescript
const client = new Anthropic({
  fetchOptions: {
    // `RequestInit` options
  }
});
```

The same object is accepted when making an individual request. If the app's plant-identification call needs a different value from the rest, it supplies its own `fetchOptions`, and the request-specific options override the ones on the client.